**I set `upstream.allowed_ips` to one new range, assuming it gets added to the defaults. Now my other MCP servers are unreachable through the tunnel. What happened?**

The setting doesn't add to the defaults; it takes their place. In the Claude Enterprise MCP tunnel stack, `upstream.allowed_ips` tells `mcp-proxy` which IPv4 addresses or ranges it can connect to. Left unset, it covers `10.0.0.0/8`, `172.16.0.0/12`, and `192.168.0.0/16`. Once you write your own list, that whole default list is gone.

Put back each private range that your other servers use. If they sit in `10.0.0.0/8` and the new range is `100.64.12.0/22`:

```yaml
upstream:
  allowed_ips:
    - 10.0.0.0/8
    - 100.64.12.0/22
```